Claude Code, in the signal-exploration workflow that Anthropic's guide "The AI Investment Firm" describes, runs inside the quantitative research codebase. It works there with a standing brief, a description of the environment that covers three things: the data catalog, the backtester that tests signals on historical data, and the coding conventions.